The only science teacher at a small school covers sixth, seventh and eighth grade and wonders whether the oldest students should face a harder writing task than the others. Anthropic's `k12-lesson-plan-creation` skill draws that line inside its grades 6–8 science structure. All three grades have a 10-minute Claim-Evidence-Reasoning Explanation phase, in which students produce a written evidence-based explanation. Grades 6–7 write it in Claim-Evidence-Reasoning format. Grade 8 introduces competing explanations, and students must address and rebut an alternative explanation. For this teacher, a sixth- or seventh-grade plan asks for a claim, evidence and reasoning, while an eighth-grade plan requires students to take up a rival account and argue against it.